To reach Claude Sonnet 5.6 through Claude Models on Google Cloud (Google managed), choose between two endpoint types: global or multi-region. Updating the model ID isn't enough for an application that moves from Claude Haiku 4.5 or from Claude Sonnet 4, 4.5 or 4.6 while still pointing at a single region, because Claude Sonnet 5.6 isn't available from regional endpoints.